**What does the signature block look like on letters from the legal-clinic client-letter skill?**

The templates in the `client-letter` skill, from the legal-clinic plugin in anthropics/claude-for-legal, end with a four-line generic sign-off:

```markdown
[Student name]
Law Student, Certified Legal Intern
Under the supervision of [Supervising Attorney]
[Clinic name] | [phone] | [hours]
```

The first line names the student who signs, and the second states that person's status. The third identifies the supervising attorney, while the last gives the clinic's name, phone number and hours. Because this form is generic, the skill says to conform it to your jurisdiction's student practice rule, which can require particular disclosure language in letters signed by law students, before the letter is sent.